**Do hook edits need a restart?**

*I've always assumed I have to quit Claude Code every time I change a hook in my settings file. Is that true?*

Normally it isn't. Claude Code picks up edits to settings files automatically, so a new or changed hook should appear in the `/hooks` menu without a restart. Give it a few seconds and look again.

A restart is the fallback. If the hooks still haven't appeared after a few seconds, the file watcher may have missed the change, and restarting your session forces Claude Code to reload the settings.